"Deducing the conceptual seed" is a step in the algorithmic-art skill in Anthropic's anthropics/skills repository. It comes before the algorithm is implemented. Claude is told to identify the subtle conceptual thread in the user's original request and to embed it as a subtle, niche reference inside the algorithm, woven into its parameters, behaviors and emergence patterns. The skill contrasts this concept with the algorithmic philosophy, the manifesto written earlier: "The algorithmic philosophy provides the computational language. The deduced concept provides the soul".